Legacy ZDR (legacy zero data retention) applies feature by feature on Claude in Microsoft Foundry. A feature is covered when Anthropic's feature eligibility table marks it as eligible, and Anthropic separately lists what Legacy ZDR does not cover. To learn which of the eligible features Microsoft Foundry offers, consult the feature support list for Claude in Microsoft Foundry.